Farid's ticket says that his Go onboarding service must produce a link for enrolling a user who already has a record in Anthropic's API. He has the record's ID and has been wondering whether to assemble the link from it by hand.

The Anthropic Go SDK creates it for him. The record is a user profile, and the beta method `client.Beta.UserProfiles.NewEnrollmentURL` creates an enrollment URL for it. The call sends POST /v1/user_profiles/{user_profile_id}/enrollment_url.

```go
// body is an anthropic.BetaUserProfileNewEnrollmentURLParams
enrollment, err := client.Beta.UserProfiles.NewEnrollmentURL(ctx, userProfileID, body)
if err != nil {
	return err
}
```

The arguments are the context, the profile ID string and an `anthropic.BetaUserProfileNewEnrollmentURLParams` value. The result is a `*anthropic.BetaUserProfileEnrollmentURL`, not a bare string. The method sits directly on `UserProfiles`, whereas action URLs have their own nested group, `client.Beta.UserProfiles.ActionURLs`.